No waiting happens at the moment work is handed off in a Claude Managed Agents multiagent session (beta). The coordinator, the agent that delegates, gets control back right away, before the delegated agent has produced anything it can read. Findings show up in a turn that comes afterward, so any step that depends on them, such as merging several reviews, has to follow that turn. The action that behaves this way is spawning a subagent.